Carlos covers for a teammate who left on vacation with a note saying she had asked for their analytics plugin to be taken out of Anthropic's directory. The plugin still turns up in a Claude app, and Carlos can't tell whether she forgot or the removal is underway.

The developer portal shows the answer. He opens the plugin from **Submissions** at claude.ai/directory/manage and opens the menu in the page header. While a request to delist is pending, that menu shows **Delist requested**. Delisting means asking the directory to stop listing a live plugin, and the change can take time to reach every Claude app, so seeing the plugin doesn't prove the request was skipped.

If the plugin is live and the menu offers **Delist plugin**, Carlos can select it to make the request himself.